**We're offboarding a client. How do we cut the Linked billing link from our end?**

You have two routes. An Admin of your Claude organization can unlink the customer in the Claude Console, or your back end can end the connection through the API. The connection is what ties the customer's Claude organization to their user profile, the record that represents them in your organization.

The customer has the same power from their side and can unlink your app. Those three are the usual ways a connection ends in Linked billing, a beta feature of Claude Platform OAuth, and some less common ones exist too. Once the connection has ended, the Claude API refuses any request billed to that customer.